**Assigned a SCIM group to a custom role, but members aren't getting its permissions. Why?**

*Claude Enterprise. The IdP group is synced and attached to the custom role. In role mappings, that group is mapped to User.*

The mapping to User is the cause. Custom role permissions apply only to members whose role is "Custom" in Organization settings > Members. When the group-to-role mapping gives an identity provider (IdP) group a different role such as User, assigning that same SCIM group to a custom role has no effect, and members get their permissions from the assigned role instead. To fix it, make sure the IdP group is mapped to "Custom" in the role mappings table at Organization settings > Organization and access.